Looking for the multiagent roster inside a thread's agent definition will not work in Claude Managed Agents on Amazon Bedrock (beta), because the list of agents that a coordinator may spawn has to be read from the session's `agent`. What a thread's definition does record is the agent as it stood when that session thread was created, along with a `version` number identifying the agent version captured. This per-thread snapshot type is called `BetaManagedAgentsBedrockSessionThreadAgent`.